No separate Claude API parameter switches on error interception, result modification, turn retries or the take-over that denies a tool call from the loop. These controls live in SDK code, which is why a helper like `generate_tool_call_response()` / `generateToolResponse()` is spelled differently from one SDK to another, and why a take-over stops the tool function only in TypeScript, Java, PHP and Ruby. Together they are the hooks of the SDK tool runner (beta), the helper that automates Claude's tool-calling loop.